A developer named Ines maintains a coding assistant that keeps a running summary of each long session. She can't decide when to refresh it, so for now a manual button does the job, and users forget to press it.

The instant compaction pattern in the Claude Cookbook's "Session memory compaction" recipe (Python, Anthropic SDK, `claude-sonnet-4-6`) defines automatic triggers. Instant compaction means building the summary, called session memory, in the background so that it is ready before the context fills. The first summary is generated after the conversation passes an initial soft token limit. From then on, Ines has two options. She can update the memory after every subsequent turn, or she can update it periodically at natural breakpoints, for example every ~10k tokens or after 3+ tool calls. The tool-call breakpoint suits her assistant, which calls tools often.